On the Free, Pro, Max and Ultra plans, Claude can install packages from approved sources while it runs code, because network access is enabled for those plans. The ability to run code and generate files such as spreadsheets and presentations is switched on by default for the same four plans. That ability is Claude's code execution and file creation feature.